An energy analytics firm runs an agent every hour to summarize solar farm output. For the weekly reliability review, a script downloads the job's entire history and discards the successes to find the few attempts that failed.

The job is a scheduled deployment in Claude Managed Agents (beta), and each trigger attempt leaves a `deployment_run` record. The ListDeploymentRuns endpoint returns the runs for one deployment and can do the filtering itself:

```
GET /v1/deployment_runs?deployment_id=...&has_error=true
anthropic-beta: managed-agents-2026-04-01
```

The `deployment_id` parameter takes the deployment's `depl_` ID, and `has_error=true` narrows the list to failures. Leaving `has_error` off gives the runs unfiltered. Results are paginated, so the script should read every page. The method is `client.beta.deployment_runs.list` in the Python SDK and `client.beta.deploymentRuns.list` in the TypeScript SDK.